**The compaction response in the Go tool runner**

The compaction response is the message that the Anthropic Go SDK's tool runner receives after `CompactBeforeNextTurn()` (beta `compact-2026-09-04`) has scheduled a summary of the conversation. The runner returns it like any other message, and it doesn't count towards `MaxIterations`, the limit on API calls. Its `StopReason` is `compaction`, and the summary sits in its first content block. Its top-level `Usage.InputTokens` and `Usage.OutputTokens` are both 0, while the cost of the compaction is reported in `Usage.Iterations`.